Claude for commerce can be adapted by hand, without its Claude Code plugin. The work on this open-source blueprint has three parts. You implement the shopping or merchant backend interface, the layer through which the agent reaches your systems, over your own services. You use the configuration flags to switch off any systems you don't have. You then set your brand name, assistant name, and voice. The code is a reference implementation to fork and adapt rather than a supported product or hosted service.